**Writing onboarding notes for new hires who'll test the Claude API from a terminal. How many setup steps should I list before their first cURL call?**

One step covers it. Anthropic's cURL examples for the Claude API begin by putting the key in an environment variable, and that is their only setup:

```bash
export ANTHROPIC_API_KEY="your-api-key"
```

Your colleagues replace `your-api-key` with a real key. Every request afterward pulls the value from that variable into the `x-api-key` header:

```bash
-H "x-api-key: $ANTHROPIC_API_KEY"
```

Mention in the notes that the header must appear on each call, alongside `Content-Type: application/json` and `anthropic-version: 2026-10-21`, because the header is what delivers the exported key to `https://api.anthropic.com/v1/messages`.